**Stripping removes all earlier thinking in one step**

On Claude Haiku 4.5, stripping of earlier thinking is not gradual. A user message that isn't a tool result removes the whole set of earlier thinking blocks (Claude's reasoning) together. After a tool loop, that set includes the block ahead of the `tool_use` call and the block ahead of the assistant's text reply, so the newest one goes along with the oldest. Claude Sonnet 4.5, Claude Opus 4.1, Claude Opus 4 and Claude Sonnet 4 follow this default on platforms that still serve them, and thinking block clearing can change it.